**Some Claude Code plugins on our machines show up as `@skills-dir`. Where do they load from, and can our organization block them? I assumed `blockedMarketplaces` handled only GitHub repos.**

`@skills-dir` plugins load from `~/.claude/skills/` or from a project's `.claude/skills/` directory. The `blockedMarketplaces` setting isn't limited to GitHub repositories, and it can block these plugins with a `skills-dir` entry:

```json
{
  "blockedMarketplaces": [
    { "source": "skills-dir" }
  ]
}
```

Because `blockedMarketplaces` is an array, this entry can sit next to others, such as a `github` entry for a blocked repository. The key is managed-only, so it goes in the settings that your organization deploys.